**Q: I'm an admin and want to push a shared CLAUDE.md to our Claude Code users through server-managed settings. Will everyone get the security approval dialog because of it?**

Not on Claude Code 2.1.260 or later. That release (September 3, 2026) changed server-managed settings so that a managed CLAUDE.md, delivered through the `claudeMd` setting, no longer triggers the security approval dialog.

The exemption covers `claudeMd` only. These server-managed settings still require approval:

- hooks
- shell-command settings
- sandbox settings
- unsafe `env` settings

If your server-managed settings include a hook or a sandbox setting alongside `claudeMd`, that other setting still needs the user's approval. Users can check their installed version with `claude --version`.